**Q: Does the sandbox in Claude Desktop Code sessions ever hide my AWS, gcloud, or SSH logins from commands? Under what conditions?**

It does in Claude Desktop 18.57950.2 and later, in two cases:

1. Claude Code's own settings turn on the sandbox. Those can be the user's settings, a repository's, or the organization's Claude Code managed settings.
2. Claude Code managed settings tighten the sandbox. They set `sandbox.failIfUnavailable`, `sandbox.network.allowManagedDomainsOnly`, or `sandbox.filesystem.allowManagedReadPathsOnly` to `true`, or set `sandbox.allowUnsandboxedCommands` to `false`.

In either case, sandboxed commands can't read saved SSH and cloud logins such as `~/.ssh`, `~/.aws`, and `~/.config/gcloud`. Within `~/.ssh`, `known_hosts`, `allowed_signers`, and public keys are excepted from this hiding.